Giving up an attempt and canceling a model call are separate actions on a self-hosted Claude Managed Agents server, and each has its own clock. An attempt is given up after its response has delivered nothing for `5m` by default, a period set by `limits.stream_idle_timeout` (`CMA_LIMITS__STREAM_IDLE_TIMEOUT`). The whole call is canceled once it has run for `20m` by default, with time spent on retries included. That overall deadline is `limits.model_call_timeout` (`CMA_LIMITS__MODEL_CALL_TIMEOUT`).